A tagged Claude Enterprise chat may report less spend under its code than it actually used. When the chat runs Research, part of each run's cost carries no tag, although the chat's messages are still counted under its tags or project. Certain background work goes untagged, and a message whose tag couldn't be checked in time is sent without one and can't be tagged afterward. Data exports, both organization and personal, may also lack chat tags for now.